**OpusClip, a video-clipping plugin for Claude**

OpusClip appears among the plugins in the Claude marketplace, at claude.com/marketplace/plugins/opusclip, under the tagline "Turn long videos into viral short clips". According to that listing, the plugin converts long videos into short clips that are ready to post, and the work happens inside Claude.

The process starts from material that the user supplies. OpusClip accepts either a video file or a YouTube URL, which the user submits for AI clipping, the step that produces short clips from the longer video. The plugin works on the footage that the user provides. Once clips exist, the user can read them along with their transcripts.

Editing comes next in the listing's description. Three kinds of refinement are named: reframing a clip, adding auto-captions, and censoring sensitive moments. Users can also organize their clips into collections, which are groups of clips.

The final stage is publication. OpusClip can generate platform-ready social copy, meaning text written to go with a clip on a social platform. It can then publish clips to the social accounts that the user has connected, or schedule them for publication. All of this is done from chat. The marketplace listing describes the plugin's range by saying that it "supports complete workflows, from raw upload to a published short."